A community food bank's volunteer developer is about to open a text editor and paste a new credential into a file on the server that connects the pantry-stock assistant.

On a Docker Compose install of a Claude Enterprise MCP tunnel, the connect token lives in `data/connect-token`, and one command writes it with the right mode and ownership. That command replaces the stored token, so first make sure the secrets manager holds the old one, and keep it there until it's revoked. Then, from the deployment directory:

```bash
(
  sudo -v && printf 'Connect token: ' && read -rs TOKEN; echo
  [ -n "$TOKEN" ] && printf %s "$TOKEN" |
    sudo install -m 0400 -o 65532 -g 65532 /dev/stdin data/connect-token &&
    sudo ls -l data/connect-token
)
```

The file gets mode `0400` with user and group `65532`. A successful listing shows the current time and a size above zero. Run the remaining switch steps in the same shell.